# Worked example: keeping Claude Desktop updated when `api.anthropic.com` is blocked

An agency uses Claude for Government, and its members run Claude Desktop on Windows and macOS. The network blocks `api.anthropic.com`. The IT team does not package Claude Desktop releases and wants the app to update itself. An administrator works through the **Config** page in the admin portal.

**Step 1: leave Block automatic updates off.** Off is the default. Turning it on would stop Claude Desktop on macOS and Windows from automatically downloading and installing updates, which suits only an organization that distributes the updates itself. This agency does not.

**Step 2: redirect the update check.** The administrator turns on **Check for updates on releases.claude.com**, which is off by default. Claude Desktop then asks `releases.claude.com` about new versions in place of `api.anthropic.com`. The setting works on Claude Desktop 1.26832.0 or later, and earlier versions ignore it.

**Step 3: allow two hosts on the network.**

- `releases.claude.com`, for the update check
- `downloads.claude.ai`, for the new versions

**Step 4: decide how long an update may wait.** The team wants updates installed within a day of download, so **Restart deadline for updates** is set to 24 hours, inside the allowed range of 1 to 72. After that wait, Claude Desktop restarts to install the update.

**Step 5: set the separate deadline for configuration.** **Restart deadline for configuration changes** has a different trigger: the app detecting that its configuration changed. It determines how long a member can put off the restart, anywhere from 0 to 336 hours (14 days), on Claude Desktop 1.40609.0 or later. The administrator enters 48 hours.

Either deadline, if left unset, uses Claude Desktop's own default.